# Design Note: An Internal Admin Wrapper over the Anthropic Go SDK

This note records how a Go wrapper around `client.Organization` in the Anthropic Go SDK should handle two places where similar method names hide different signatures.

## Update methods do not share one shape

Two `Update` methods show the difference:

```go
client.Organization.Workspaces.Update(ctx context.Context, workspaceID string, body anthropic.OrganizationWorkspaceUpdateParams) (*anthropic.Workspace, error)
client.Organization.ComplianceSettings.Update(ctx context.Context, body anthropic.OrganizationComplianceSettingUpdateParams) (*anthropic.OrganizationComplianceSettings, error)
```

Both send POST. The workspace update goes to /v1/organizations/workspaces/{workspace_id}, so it needs an ID. The compliance settings update goes to /v1/organizations/compliance_settings, a path with no ID in it. The matching read, `client.Organization.ComplianceSettings.Get(ctx)`, sends GET to that path, accepts nothing beyond the context, and returns the same `*anthropic.OrganizationComplianceSettings` type.

Decision: the wrapper exposes a separate function for each update and avoids a single signature that always demands an ID. Reviewers should also watch the spelling, because the params type has the singular `ComplianceSetting` while the service and the response type have the plural `ComplianceSettings`.

## List methods return two container types

The SDK's list results split as follows:

| Listing | Returned type |
|---|---|
| Workspaces | `*pagination.Page[anthropic.Workspace]` |
| Workspace members | `*pagination.Page[anthropic.WorkspaceMember]` |
| Workspace rate limits | `*pagination.PageCursor[anthropic.WorkspaceRateLimit]` |
| Workspace service accounts | `*pagination.PageCursor[anthropic.ServiceAccountWorkspaceMember]` |
| Organization rate limits | `*pagination.PageCursor[anthropic.OrganizationRateLimit]` |

Decision: the wrapper keeps one helper typed for `pagination.Page` and another typed for `pagination.PageCursor`. The two member-like listings under a workspace fall on opposite sides, with members using the first helper and service accounts using the second.